No pruning code is needed for old reasoning in a Claude API conversation history. A chat application can pass every earlier assistant message back with its reasoning intact, because the choice of what stays in the context belongs to the model receiving the request. Claude Sonnet 5.5 and Claude Haiku 4.5, for example, have different defaults, and each applies its own. The content handled this way is the set of thinking blocks that Claude produced in earlier responses.